Fundraise Up for Organizations is presented in its Claude marketplace listing as a plugin for both broad and detailed fundraising questions. Fundraise Up says users can get a quick fundraising pulse check or dig into the details. The listing describes the range and the method in one sentence: "From a leadership briefing to a closer look at a single donation, start with a question and build from there."